**My understanding is that if I ask Anthropic to erase my personal data from its training material, it has no choice but to say yes. Correct?**

That overstates it. Laws like the GDPR and UK GDPR give individuals rights such as requesting erasure, but privacy rights are not absolute. Anthropic may decline a privacy rights request relating to its training data if it has a lawful reason for doing so. The example it gives is a public interest in the information staying available. Someone who feels their request was not adequately addressed has the right to complain to their local supervisory authority. Anthropic states this in its privacy guidance for consumer products such as Claude Free, Pro and Max.